**From chat tools to agents: where Claude Cowork fits**

Anthropic's guide to deploying Claude across an organization begins with a shift in how people work with AI. Until recently, it says, most AI tools were conversational. A person typed a question, and the tool returned an answer inside a chat window. Agents work on different terms: the person describes the outcome they want, and the AI plans the steps, carries them out and hands over something tangible across the person's files and tools. The guide credits coding agents with paving the way and says that functions outside software engineering are now transforming their work by building specialized agents.

Claude Cowork is the Anthropic product where this kind of work happens for knowledge workers, much as Claude Code is the agentic harness for developers. It runs on the desktop and reaches work in the places where it is already kept. These are local files and folders, connected cloud apps such as Slack and Google Drive, and the browser, which it reaches through Claude in Chrome. Claude can also operate in both Excel and PowerPoint and take context from one into the other, so an analysis and the deck that presents it come out of one session.

The guide names agency as the thing that separates Cowork from a chat window. A user does not have to restate a brand voice, a data schema or an approval process at every turn, because Claude keeps that context for the length of the task. In the guide's description, Claude moves "between the spreadsheet, the slides, and the memo the way a colleague would."